A freelance photographer named Devon has hundreds of unsorted downloads, file names like "final2" and "scan_new," and a pile of receipt images that he types into a spreadsheet by hand every quarter.

Claude Cowork, Anthropic's agentic tool for multi-step knowledge work on paid Claude plans, handles all three chores. Devon can ask, "Organize my Downloads folder by type and date," and Claude sorts hundreds of files into categorized folders. He can have files batch renamed with a consistent pattern such as YYYY-MM-DD formatting. He can also drop his receipts into one folder and ask Claude to create a formatted expense report.

Claude can only read and write files in folders that Devon has connected. Because it takes real actions on those files, he should review Claude's planned actions before allowing it to proceed.